**The connect-the-extension tab in Claude Code**

The browser tab that prompts you to connect the Claude in Chrome extension is opened by Claude Code just once: when it first installs its native messaging host configuration file, the file Chrome reads on startup for Chrome integration. A later Claude Code session may rewrite that file, for instance after you switch builds or config directories, and in that case the tab is not opened again.